**After bumping the model ID from Claude Fable 5.1 to 5.2, our logs filled up with HTTP 400s. Where do I start looking?**

Start with the three new causes of a 400 error that came with Claude Fable 5.2 and Claude Mythos 5.2 at their launch on November 9, 2026:

1. **Prefix check.** A request that failed it with `prefix_mismatch_behavior` unset got a 400 on every account. Look for code that changes `system`, `tools`, or earlier messages.
2. **Earlier computer tool.** `computer_20251124` returned a 400 everywhere except Amazon Bedrock. The fix was moving to the computer use toolset.
3. **Advisor pairing.** When either model was the executor for the advisor tool, the advisor had to be Claude Fable 5.2 or Claude Mythos 5.2. Any other advisor returned a 400.